**`source` or `content` in a skill's `file` block: does the choice matter beyond style?**

*Both seem to publish the same file with `anthropic_skill`, so I've been picking whichever is handy.*

The choice changes what Terraform state keeps. With the Anthropic Terraform provider, each `file` block sets `path` and exactly one of the two arguments. `source` names a file on disk, binary files included, and state stores only that file's hash. `content` is text written in the configuration, and state stores it in plain text.

```hcl
file {
  path   = "my-skill/SKILL.md"
  source = "skills/my-skill/SKILL.md"
}

file {
  path    = "my-skill/notes.md"
  content = "Use short headings."
}
```

Here state holds a hash for `SKILL.md` and the full sentence for `notes.md`.